A product manager named Lucas hands his developer a wish list for a panel-discussion site: highlight whoever is talking, prompt a panelist when the moderator wants them to speak, track the user's own sound, and detect when the browser refuses to play anything.

Each item matches one of four audio events in the reference table for the Zoom Video SDK for Web, in the event-handling guide of the partner-built Zoom plugin (Anthropic's knowledge-work-plugins repository). `active-speaker` fires when the active speaker changes, `host-ask-unmute-audio` when the host requests an unmute, `current-audio-change` when the local audio state changes, and `auto-play-audio-failed` when the browser blocked autoplay. The guide's `ZoomEventHandler` class registers all four in one method, through an `on` helper that also records each handler for later cleanup:

```javascript
setupAudioEvents() {
  this.on('current-audio-change', this.handleAudioChange.bind(this));
  this.on('host-ask-unmute-audio', this.handleUnmuteRequest.bind(this));
  this.on('active-speaker', this.handleActiveSpeaker.bind(this));
  this.on('auto-play-audio-failed', this.handleAutoPlayFailed.bind(this));
}
```